**Personal preferences that vanished from the agent**

Dario, a freelance data engineer, keeps his own writing preferences in his home folder and some extra notes beside one client's code. His Python agent, configured with `setting_sources=["project"]`, sees neither.

In the Claude Agent SDK, those files belong to two other setting sources. Including `"user"` loads `~/.claude/CLAUDE.md` and the user rules in `~/.claude/rules/*.md`. Including `"local"` loads `<cwd>/CLAUDE.local.md`, plus any `CLAUDE.local.md` in parent directories, where `<cwd>` is the agent's working directory. An explicit list opts in only to the sources it names, so Dario's list skipped both.

```python
options = ClaudeAgentOptions(
    setting_sources=["user", "project", "local"],
    allowed_tools=["Read", "Edit", "Bash"],
)
```

Leaving the option out altogether is equivalent to this three-item list. TypeScript calls the option `settingSources`.